Committed Priority Tier capacity on the Claude API has a ceiling, set in input tokens per minute and output tokens per minute. Requests beyond that ceiling automatically fall back to the standard tier, the default tier with best-effort availability. The `service_tier` field in the response's `usage` object reports which tier was assigned. Requests that do get Priority Tier also draw on the regular rate limits, and a request that would exceed those limits is declined. Service tiers are legacy, and this behavior concerns only existing commitments, as new ones are not sold.